The clinical-trial-protocol skill in anthropics/healthcare includes platelet and anemia rows in its template hematologic toxicity table. Grade 3 thrombocytopenia (25-<50 × 10^9/L) and Grade 4 (<25 × 10^9/L) are held until platelets reach ≥75 × 10^9/L. Grade 4 and bleeding cases restart one dose level lower, with bleeding also required to resolve first, while Grade 3 is reduced only if recovery takes more than 7 days. Grade 3 anemia (hemoglobin, Hgb, <8 g/dL) continues treatment with transfusion as needed. Grade 4 anemia is held and transfused until Hgb ≥9 g/dL, then reduced one level. The skill's protocols are preliminary drafts.